**Q: What does "Currency" mean in the claude-md-improver rubric?**

It measures whether a CLAUDE.md file is up to date with the code it describes. Currency is one of the 15-point criteria used by the claude-md-improver skill, which ships in the CLAUDE.md Management plugin in the anthropics/claude-plugins-official repository. A file earns the full 15 points when it reflects the current codebase, meaning that commands work as documented, file references are accurate and the tech stack is current.

Staleness lowers the score in steps. A mostly current file with minor staleness receives 10 points, one with several outdated references receives 5, and a severely outdated file receives 0.